A hand-written HTTP client at a moving company attaches one beta header to every Claude Managed Agents request. To pick up new memory behavior, an engineer appends a second value, and calls to memory store endpoints start returning `400`.

The two values can't be combined there. On July 2, 2026, the `agent-memory-2026-07-22` beta header replaced `managed-agents-2026-04-01` on memory store endpoints, and sending both returns a `400` error. Memory store requests should carry the new value alone:

```
anthropic-beta: agent-memory-2026-07-22
```

Going back to the old value was not a lasting way to avoid the change. `managed-agents-2026-04-01` was set to adopt the same memory list behavior on July 22, 2026: server-defined ordering with `order_by` and `order` ignored, `depth` limited to `0`, `1` or omitted, and a `path_prefix` that ends with `/`.